Before writing an integration that sets tags on claude.ai projects with an Admin API key, a developer needs the ID of each project and the right beta header, because the capability is in beta on Claude Platform. The calls go to the project tag endpoints, and the header value that belongs to them is:

```
ce-project-tags-2026-10-09
```